Reading the code of a Claude API application may suggest that caching a long prompt would help a great deal, yet no run has been timed. Writing down a saving in seconds at that point would dress a guess as a measured result. Until timing exists, the change gets a relative size and nothing more, chosen from the largest / medium / small scale used for unmeasured latency changes.